Plans, addons, items and item prices in Chargebee are covered by eight tools that share the prefix `products_lookup-`. After that prefix, the plan tools are `search_plans_tool` and `retrieve_plan_tool`, and the addon tools are `search_addons_tool` and `retrieve_addon_tool`. Items have `retrieve_item_tool` and `list_items_tool`, while item prices have `retrieve_item_price_tool` and `list_item_prices_tool`. All eight come with the Chargebee plugin for Claude.